One tool is all that the marketplace listing shows for Claude's audiobook recommendation connector. That single tool carries the name Recommend, and the connector it belongs to is Audible. Once added to Claude, the connector supplies audiobook recommendations and previews from Audible in response to requests about genre, mood, topic and similar starting points.